**Will the repo's guardrails hold in the cloud?**

Daniel maintains a payments service. His team committed hooks and rules that block some actions and require confirmation for others, and he wants to know if they still apply when colleagues run Claude Code with `claude --cloud`.

They do, under conditions. A Claude Code cloud session clones the repository, so the hooks plus the `deny` and `ask` permission rules in `.claude/settings.json` come along. They apply if the session started with one repository and none has been added since.

The exceptions are Claude Tag sessions and the sessions that load less configuration: cloud threads in a project, PR Steward sessions and Approvals classifier runs.

Daniel tells the team to keep these sessions to a single repository. He also notes that `allow` rules differ: they aren't available in an Anthropic-hosted environment.